Some of the engineers on a platform team launch coding agents by typing commands, others from scripts, and one from an internal app. Their lead asks whether all of these can end up visible in one place.

With Warp, the agentic development environment built on an open-source terminal, they can. Anthropic's Warp case study says developers run coding agents such as Claude Code and Warp Agent, Warp's own agent, either locally or in the cloud. Users can start agents from any surface through a CLI (command-line interface), an API or an SDK, which covers the lead's three kinds of launcher. All of the agents are then managed in a central control plane, so the way an agent was started doesn't decide where the team looks for it.